**Orphaned tool call sitting above a `fallback` block. Do I owe the API a result for it?**

No, and you shouldn't produce one by running the tool. With Resumable Messages (beta on the Claude API, header `resumption-2026-10-08`), a `fallback` block marks where another model took over a refused turn. The API skips any tool call that meets these three conditions:

- It has no result.
- It comes before a `fallback` block.
- It is in the same `assistant` message as that block.

A skipped call must not be executed by your application. If the refusing model requested a refund tool and never got a result, for example, no refund should be issued from that call. Leave the block in `messages` as you received it.